**Q: Our observability dashboard covers the database and the web tier, but the Claude API calls from our Python service are a blind spot. What's the supported way to trace them?**

Use OpenTelemetry tracing, which the Anthropic Python SDK supports. The condition is that your application registers an OpenTelemetry tracer provider. Once a provider is registered, the SDK emits a span, a trace record of one operation, for each request that it sends. A `client.messages.create()` request to Claude, for instance, shows up as a span without you writing one by hand. You can then send those spans to your observability platform. Anthropic's guide titled "Set up OpenTelemetry with the Anthropic SDK" covers that export step.